**Progress updates and the silent agent (Claude API)**

Progress updates are the notes written between tool calls by the Claude models that produce them; not every model does. The Claude API returns these notes as thinking blocks, and those blocks are empty by default. An application that hasn't chosen to show progress updates therefore presents an agent that seems to say nothing from one tool call to the next. Showing them is the fix.